The `steward:` block in a repository's `.claude/skills/steward/SKILL.md` file determines which bots Claude Code's PR Steward serves. On github.com, PR Steward works on pull requests from another service's bot only if this block lists that bot. Two cases fall outside this route: on GitHub Enterprise Server, or when `claude[bot]` opened the pull request, you fix failing checks yourself.